Claude for commerce covers the buying side and the selling side of a store in one open-source blueprint. Customers get a shopping agent that runs inside the business's app. The people running the store, who may be the company's own operations staff or sellers on its platform, get a merchant agent. Both agents come with working code for three runtimes: the Messages API, the Claude Agent SDK, and Claude Managed Agents. Developers should treat it as a reference implementation to fork and adapt, because it is neither a supported product nor a hosted service.